Cleaning up after a received share in the Zoom Video SDK for Web has to allow for two result shapes: a list of elements or a lone element. The Zoom plugin's example handles both when `active-share-change` reports `'Inactive'`, branching on `Array.isArray` and removing each element from the page with `.remove()`. The result it inspects comes from `detachShareView`, the call that stops VideoPlayer-based share viewing.

```javascript
if (state === 'Inactive') {
  const elements = await stream.detachShareView(userId);
  if (Array.isArray(elements)) {
    elements.forEach(e => e.remove());
  } else if (elements) {
    elements.remove();
  }
}
```